Last year's beta still powers a dental-supply distributor's bot, which operates a desktop ordering program through `computer_20251124`. The team wants something stable, wants web browsing too, and is considering moving the bot to a hosted agent.

On the Messages API, the stable option is `computer_toolset_20260801`, which succeeds the beta `computer_20251124` and `computer_20250124` and needs no beta header. Those earlier versions are available on the models listed for them. For browsing, `browser_toolset_20260801` is the first version of the browser use tool.

```json
{ "type": "computer_toolset_20260801" }
```

Both are client toolsets: one `tools` entry declares a fixed set of member tools, and the application runs every call. The hosting idea meets a limit, because neither is currently available as an agent tool in Claude Managed Agents. That product has its own built-in agent toolset, MCP toolsets and custom tools.